There is no need to download finished files from a chat window when working in Claude Cowork. A comparison chart, a written summary or a slide deck that Claude produces is saved straight into the working folder on the user's computer. After a board-prep analysis, for example, the chart and its accompanying summary are already sitting in the folder, ready to open.